Unsaved changes and a non-default workspace each stop the Claude Console from publishing a Sign in with Claude OAuth app (beta). For the first, go through the app's tabs and save anything pending, because the Console won't let you publish until you do. For the second, switch to your organization's default workspace, since a review can't be sent from any other one. After both are handled, click **Submit for review** on the app's page.